**Replacing a homemade restart alias**

On the server behind a florist's delivery system, a shell alias restarts just the proxy container whenever someone edits the Claude Enterprise MCP tunnel's settings. Staff occasionally see a tool call from Claude fail at that moment.

The alias is a likely cause, since restarting the proxy on its own can cut open calls. On Docker Compose, the proxy (`mcp-proxy`) and the tunnel client (`tunnel-client`) are created again together. Edit the files in `config/`, then run this in the install's deployment directory:

```bash
docker compose stop tunnel-client &&
  docker compose up -d --force-recreate mcp-proxy tunnel-client &&
  sleep 5 && docker compose logs mcp-proxy
```

Stopping the tunnel client first gives open calls up to 60 seconds to end. The printed log should show `mcp-proxy listening`. The host takes no new requests until the new tunnel client connects.